**More than 20 images in one request**

Past 20 images in a single request, the Claude API holds every image to a tighter limit. A long computer use run can reach that count. Exceeding the model's image limits is fatal to a run, because the API rejects the image, and nothing in the SDK shrinks it for you: images are neither inspected nor resized. Sizing is therefore the job of your driver, for `zoom` output as well as full screenshots. The driver is your subclass of `BetaAbstractComputerToolset20260801`, available in beta in Anthropic's Python and TypeScript SDKs.